# Test plan for a Claude Code plugin migrated from `.claude/`

This plan verifies `my-plugin`, a Claude Code plugin built by copying a project's skills, agents, and hooks out of `.claude/`.

**Start a session.** The `--plugin-dir` flag loads the plugin for this session only:

```bash
claude --plugin-dir ./my-plugin
```

**Set the options.** If the plugin has `userConfig` options, don't wait for their dialog. Loading with `--plugin-dir` doesn't open it, and neither does `claude plugin install` in the shell. Once the plugin is loaded, type `/plugin configure my-plugin` in the session.

**Exercise the skills and subagents.** They now carry the plugin name as a prefix. The former `/deploy` skill runs as `/my-plugin:deploy`. To check the former `reviewer` agent, ask Claude to use `my-plugin:reviewer`.

**Fire the hooks.** Each hook is tested by triggering the event it matches. Suppose `my-plugin/hooks/hooks.json` contains this linter hook:

```json
{"hooks": {"PostToolUse": [{"matcher": "Write|Edit", "hooks": [{"type": "command", "command": "f=$(jq -r '.tool_input.file_path') && npm run lint:fix -- \"$f\""}]}]}}
```

It runs `npm run lint:fix` on every file Claude writes or edits, so asking Claude to edit a file triggers it.

**Measure the effect on Claude.** The earlier checks exercise each component, yet a plugin that loads with no errors can still fail to guide Claude as you intended. Write test cases and run `claude plugin eval` from the shell. The command executes the cases with the plugin and again without it, and scores the difference between the runs.